# Troubleshooting the web fetch tool in the Claude Messages API

These entries cover the `web_fetch` tool in `POST /v1/messages`.

**A link that the user pasted is not fetchable.** Check `url_sources.user_input` on the tool definition. It decides whether URLs in user messages can be fetched, and `{"type": "none"}` turns them off. Change it to `{"type": "all"}`. Those are its only two forms, so an `only` or `except` list is not an option for this field.

**URLs from another server tool's output do not count, even with `server_tool_results` set to `all`.** The field `url_sources.server_tool_results` accepts `all`, `none`, or an `only` or `except` list of server tool names from `tools[]`. Whatever the setting, results from `web_search` and `web_fetch` are the only server tool results that ever supply URLs.

**`use_cache` or `response_inclusion` is set on a version that lacks it.** The type `web_fetch_20260209` has neither field. `web_fetch_20260309` adds `use_cache` for bypassing cached content, and `web_fetch_20260318` has both.

**Fetch blocks are missing from the response.** Look for `"response_inclusion": "excluded"`. When a `code_execution` call that completed in the same turn consumed the fetch result, this value removes the nested `server_tool_use` block and its result block entirely. Setting `"full"`, the default, returns the complete content.

```json
{"type": "web_fetch_20260318", "name": "web_fetch", "response_inclusion": "full"}
```

**Fetch blocks appear despite `"excluded"`.** This is expected in two cases: the call was direct, or the `code_execution` call paused before completing. Such results always come back in full so that they can be sent back on the next turn. `web_search_20260318` follows the same rules.